**We're on Claude Platform on AWS. I assumed I'd still list deployment runs at api.anthropic.com, just with other credentials. Correct?**

The host changes too. On Claude Platform on AWS, the beta List Deployment Runs endpoint for Managed Agents lives at a regional URL with your AWS region in the hostname:

```
https://aws-external-anthropic.$AWS_REGION.api.aws/v1/deployment_runs
```

Set `AWS_REGION` to your region, and send a GET request there rather than to `api.anthropic.com`. The path, `/v1/deployment_runs`, matches the one on the Claude API, and so do the headers `anthropic-version: 2026-10-21` and `anthropic-beta: managed-agents-2026-04-01`. The region appears a second time in the request, in the AWS SigV4 signing option for curl: `--aws-sigv4 "aws:amz:$AWS_REGION:aws-external-anthropic"`.